When Terraform destroys or replaces an Anthropic workspace, the workspace is archived, and by default the Anthropic Terraform provider refuses to do either. A user who does want the workspace destroyed or replaced must first turn that refusal off and apply the change before going further. The switch is the Boolean `deletion_protection` argument of `anthropic_workspace`, which is `true` unless set:

```terraform
deletion_protection = false
```